To confirm that a Zoom Marketplace app deletes a customer's installation after an uninstall, a pre-submission test can send a simulated `app_deauthorized` webhook for a test account and then look that account up. A null lookup result means the installation was deleted:

```javascript
await simulateWebhook('app_deauthorized', {
  account_id: testAccountId
});

const installation = await getInstallation(testAccountId);
console.assert(installation === null, 'Installation should be deleted');
```

The partner-built Zoom plugin in Anthropic's knowledge-work-plugins repository gives this test as `testDeauthorization()` in its Marketplace Publishing & ISV Guide.